Uploading a PDF attachment to a Zoom Commerce deal registration or quote takes a different OAuth scope than retrieving files from it. The Zoom plugin for Claude, in its granular scopes reference, assigns the three Platform endpoints as follows:

| Task | Granular scope |
|---|---|
| Get details of all files on a quote or deal registration | `zoom_commerce:read:file:admin` |
| Download one of those files | `zoom_commerce:read:file:admin` |
| Upload an attachment PDF | `zoom_commerce:write:file:admin` |